**The OpenTelemetry GenAI semantic conventions and Claude traces**

The OpenTelemetry GenAI semantic conventions are the conventions that Claude traces on the Claude Platform follow. Because of this, Anthropic says, data from Claude and data from other providers works in the same tools and dashboards. The traces come from Claude Managed Agents, the Messages API, and Anthropic SDKs, and Anthropic announced them in public beta on October 14, 2026.